`countersignatory_spot_index` shows the going rate for every market on Countersignatory, the Claude marketplace plugin where software buys bounded human judgments. Alongside the rates it reports the urgency multipliers, the derivation of each price, and the published wage floor for responders, the people who answer orders. That floor is $0.25 net per active minute.